**An empty `content` array in a local session transcript**

When the Compliance API cannot return a turn's content from a Claude Enterprise local session, the message arrives with an empty `content` array and an explanation in `provenance.reason`. Content past its retention period reports `retention_elapsed`. One message larger than the per-message size bound reports `oversize` and keeps its place in the transcript without its content. The other reasons are `not_captured`, `client_aborted` and `cmek_key_revoked`, the last reserved and not returned at present. All of them belong to the provenance type `content_unavailable`.